At a camera rental counter, staff look up orders through a Go assistant built on the Claude API. The developer wants the tool definition to show what a valid call looks like, and his first attempt is a slice of bare strings holding order numbers.

The Go SDK's field for tool input examples has a different shape. `InputExamples` on `anthropic.ToolParam` is a `[]map[string]any`, and each map is one example input for the tool, with property names as keys. When the schema defines a string property `order_id`, an entry looks like `{"order_id": "A-1001"}`.

```go
InputSchema: anthropic.ToolInputSchemaParam{
    Properties: map[string]any{"order_id": map[string]any{"type": "string"}},
    Required:   []string{"order_id"},
},
InputExamples: []map[string]any{{"order_id": "A-1001"}},
```

A second example would be a second map in the slice. The field is not in beta, so it requires no beta namespace and no header.